**Q: Most of the Zoom Phone scopes I've seen end in `:admin` or `:master`. What do the scopes for device line keys look like?**

They come in three forms, because an unsuffixed scope is listed alongside the `:admin` and `:master` variants. The granular OAuth scopes reference in the partner-built Zoom plugin for Claude (anthropics/knowledge-work-plugins) has two endpoints in its Device Line Keys group. "Get device line keys information" uses `phone:read:device_line_keys`, `phone:read:device_line_keys:admin` or `phone:read:device_line_keys:master`. "Batch update device line key position" uses `phone:update:device_line_keys`, `phone:update:device_line_keys:admin` or `phone:update:device_line_keys:master`. By contrast, the reference's Common Areas and Dashboard groups for Zoom Phone list only the suffixed forms.